`anthropic_beta_spend_limit`, a resource in the Anthropic Terraform provider, works under the rule that an organization has one spend limit per scope and period. If a limit already exists for the `scope` and `period` in the configuration, applying the resource takes that limit over and sets its `amount`. Destroying the resource then deletes the limit, even though it existed before Terraform managed it.